The synthetic sample note of Anthropic's clinical-note-extract skill, in the GitHub repository anthropics/healthcare, is written as a pulmonary consult for COPD. It opens with the reason for consult and continues through HPI, PMH and medications. A pulmonary function test (PFT) table follows, with columns for pre-bronchodilator values, post-bronchodilator values and percent predicted. After the table come an interpretation and a combined assessment/plan. The note describes no real patient.